Priya maintains a small JavaScript library and lets Claude Code run its build scripts inside the sandbox. While debugging, she printed the environment of one sandboxed command and saw her npm publishing token sitting there in full. She had assumed the sandbox hid it.

Claude Code protects environment variables only when told to. The setting is `sandbox.credentials.envVars`, which denies or masks environment variables for sandboxed commands. It is unset by default, so no environment variables are protected. Its value is an array of objects. Each object has a `name` and a `mode` of `"deny"` or `"mask"`, and a `mask` entry can carry optional mask fields such as `injectHosts`.

Her builds don't need the token, so Priya adds one entry:

```json
{
  "sandbox": {
    "credentials": {
      "envVars": [
        { "name": "NPM_TOKEN", "mode": "deny" }
      ]
    }
  }
}
```